# Escape and Shift+Return in Claude Slides and Claude Design

Escape and Shift+Return both move outward in the Claude Slides and Claude Design editors, where content is nested: slides contain objects, artboards contain layers, and groups contain their own objects. Escape finishes editing text, and then takes you back out to the slide, or out of the artboard. Shift+Return goes up one level at a time. Return is the key labeled Enter on Windows keyboards.